Writing a small internal helper, a backend developer at a publishing house wants a function that looks up one of his organization's Claude environments. He drafts it to accept a display name like "Editorial" and then wonders where in the request that value belongs.

The Claude API's Get Workspace endpoint (beta) identifies its target by ID. It has exactly one path parameter, `workspace_id`, a string holding the ID of the Workspace to retrieve, and the value goes at the end of the URL path:

```
GET /v1/organizations/workspaces/{workspace_id}
```

His function should therefore take the Workspace ID as its argument and insert it into the path. With an ID shaped like the one in the example response, the path reads `/v1/organizations/workspaces/wrkspc_01AbCdEfGhJkLmNpQrStUvWx`. The name he started with comes back in the response, where the example shows a `name` field.